On the `claude_code_user_plugins_updated` activity in Anthropic's Compliance API feed (`GET /v1/compliance/activities`), `new_value` and `previous_value` describe one Claude Code plugin's enabled state. They apply when a single plugin's state changed: `new_value` holds the targeted plugin's new enabled state and `previous_value` holds the state it had before. `previous_value` is null in two cases, when the plugin did not previously exist and when multiple plugins changed. Each field is an optional string or null.